**Two of our automation jobs sometimes write Claude Tag settings at the same moment. What happens to the loser?**

It can get a `409` conflict error. The Claude Tag API (beta, Claude Enterprise only) can return that status when another change is made while your request is running. A `409` usually means that the API stored no setting from the request.

Note the word "usually": it isn't a guarantee that nothing was stored. If your job depends on the exact state, read the Slack channel or workspace again and compare its stored values with what you meant to write before you resend. The other change may also have altered the settings that your job was about to set.